# Access request ticket: credentials for Claude API user profiles

**Summary.** The backend team is adding user profiles, which are per-end-customer records whose `uprof_` IDs go on Claude API requests so that Anthropic can tell end customers' traffic apart. This sample ticket lists what the team needs from the platform administrators.

**1. Confirm the organization.** User profiles are created in the organization that serves end customers. Our own usage needs no user profile. We don't yet know whether that usage should sit in an organization of its own, so please ask our Anthropic account team. A company without an account team would ask Anthropic support. If any of this traffic uses Claude through a cloud platform, tell us before we create the first user profile, because that platform determines which organization holds the user profiles and how the IDs are sent.

**2. Issue a credential for the onboarding service.** This service creates and manages user profiles. It needs an access token for that organization with the `workspace:developer` scope, plus the developer role or higher. Workload Identity Federation can supply the token. We aren't requesting an Admin API key, because the work doesn't need one.

**3. Leave the request service as it is.** Any credential from that same organization that can call the Messages API can send user profile IDs.

**What happens next.** Once items 1 to 3 are settled, we run `claude update` and then, in Claude Code in the repository that builds our requests, this subcommand of the bundled Claude API skill:

```text
/claude-api user-profiles
```

It edits code only after we approve its plan, and it asks before sending API requests to test the changes. An engineer will review the new code.